**Links in a Cowork scheduled task's prompt**

A scheduled task's prompt is the task's own set of instructions. In Manual mode, Claude fetches the links in that prompt without asking. Claude can write or change the prompt for you, so check its links each time it does. This holds for Cowork tasks that run on your computer in the latest Claude Desktop version. Earlier versions and cloud tasks can differ, and deployments with an organization's own model provider aren't covered.